`web_search` and `web_fetch` are subject to `allowed_hosts` when a Claude Managed Agents (beta) cloud environment uses `limited` networking. An agent that uses only these two tools therefore has no need for `unrestricted` networking, provided its sites can be listed. Each site goes into `allowed_hosts`. Adding the same sites to the `allowed_domains` setting of `web_search` makes the tool search them. One side effect needs attention: every host in `allowed_hosts` becomes reachable from the sandbox as well, not just from the web tools.